The `/corporate-legal:customize` skill in Anthropic's corporate-legal plugin (repository anthropics/claude-for-legal) includes an example of explaining a materiality threshold change, illustrated as $250K to $500K. In it, Claude tells the user: "`/diligence-issue-extraction` and `/material-contract-schedule` will now treat $500K as the cutoff. Existing findings stay as logged; re-run if you want the new threshold applied retroactively." The two dollar figures are an illustration of how Claude should describe a change's downstream effect.